An extended thinking budget, set in the Claude Messages API through `budget_tokens`, has two suggested starting points. Short tasks begin near 1,024 tokens, and complex tasks begin at 16,000 or more. From there, results decide whether to raise or lower it. Raising the budget allows more reasoning, but the returns diminish and latency grows. Extended thinking is deprecated and applies to earlier models such as Claude Opus 4.5 and Claude Haiku 4.5.